**I'd assume in-house lawyers and firm associates end up tweaking the same parts of the litigation-legal profile. True?**

No, the sections differ by role. According to the cold-start-interview skill of the litigation-legal plugin in Anthropic's claude-for-legal repository, in-house counsel most often adjust two parts of the practice profile, the file of setup answers: the severity × likelihood thresholds and the outside counsel bench. Firm associates adjust other parts. They most often revise the case theory, especially the pivot fact, and the house brief style that was extracted from the seed brief, the sample brief in house style that they shared during setup. The skill has Claude name these sections when it closes setup, adding that "When an output feels off, the fix is usually here."